Priya runs a data team whose agents use an environment she set up months ago on the Claude API. The settings have drifted from what the team needs, and her plan is to make a fresh one and repoint every script at the new ID.

She can change the existing one instead. The Claude API's Update Environment method, which is in beta, updates an existing environment's configuration. The call is `POST /v1/environments/{environment_id}`, and `environment_id` is a string path parameter that names the environment to change:

```bash
curl https://api.anthropic.com/v1/environments/$ENVIRONMENT_ID \
    -H 'Content-Type: application/json' \
    -H 'anthropic-version: 2026-10-21' \
    -H 'anthropic-beta: managed-agents-2026-04-01' \
    -H "Authorization: Bearer $ANTHROPIC_API_KEY" \
    -d '{"name": "python-data-analysis"}'
```

Two limits apply to her plan. An archived environment cannot be updated, and an environment's type, cloud or self-hosted, cannot change after creation.